**Q: Is there a maximum size for a Claude Code settings file? Ours is generated by a script and keeps growing.**

Yes, the limit is 2 MiB (mebibytes), which is 2,097,152 bytes. A settings file larger than that makes Claude Code report this command-line error:

```
Error: Settings file exceeds the 2MiB limit
```

Because a script writes your file, check the size of its output as part of generation and keep it within 2 MiB. If you already see the error, look for entries that the script duplicates or that you no longer need, remove them until the settings file is back within the limit, and start Claude Code again.